`awaySummaryEnabled` set to `false` stops the one-line recap that Claude Code shows when you return to the terminal after a few minutes away. Turning off **Session recap** in `/config` also stops it.

```json
{
  "awaySummaryEnabled": false
}
```

For a single session, `CLAUDE_CODE_ENABLE_AWAY_SUMMARY` takes precedence over the key. The override works in either direction: it can enable the recap when the key disables it, or disable it when the key enables it.